**Q: n8n plugin for Claude: what can it do with data tables?**

The n8n plugin for Claude manages n8n data tables with seven tools. Three act on tables as a whole: `search_data_tables` searches them, `create_data_table` creates one and `rename_data_table` renames one. Another three change columns: `add_data_table_column`, `delete_data_table_column` and `rename_data_table_column` add, delete and rename a column respectively. The seventh, `add_data_table_rows`, adds rows to a table. Data tables are also one of the resources that the plugin's Claude marketplace listing says you can search and manage, along with workflows and projects.